**`YUVRawDataI420` accessors**

`YUVRawDataI420` is the object that represents one raw video frame in the Zoom Windows Meeting SDK, handed to code as a `YUVRawDataI420*` pointer. `GetStreamWidth()` and `GetStreamHeight()` return its dimensions. Three methods reach the planes of the YUV420 (I420) image: `GetYBuffer()` for brightness, `GetUBuffer()` for blue-difference color and `GetVBuffer()` for red-difference color.

```cpp
void ProcessFrame(YUVRawDataI420* data) {
    int width = data->GetStreamWidth();    // e.g., 1920
    int height = data->GetStreamHeight();  // e.g., 1080

    const char* yBuffer = data->GetYBuffer();  // Brightness
    const char* uBuffer = data->GetUBuffer();  // Blue-difference
    const char* vBuffer = data->GetVBuffer();  // Red-difference
}
```